"The final block in an assistant message cannot be `thinking`" is a 400 `invalid_request_error` that the Claude API raises when the request's last message is an assistant message and its last block is thinking. A response that was cut off is often the origin. Either of two fixes works. You can append a `user` message after the assistant message, or you can delete the cut-off message and repeat the request with `max_tokens` set higher.